**Checklist: before you call a Claude API latency change finished**

Work through these items before announcing that an application built on the Claude API got faster.

1. **Restate the goal as a metric and a percentile.** A target like "p90 under 10 s" says that the 90th percentile of a particular wait must fall below ten seconds. An average, or a different wait, answers another question.

2. **Count the tasks in the timing data.** A percentile can be reported only when enough tasks were timed to show it. If the sample is too small for p90, the result cannot be described as meeting the target, however good the individual timings look.

3. **Check that the comparison came from one run.** The current setup and the change are timed on the same tasks from the same client, because latency varies with traffic load and time of day.

4. **Find the quality evidence.** The project's eval, its test of answer quality, must show that answers held. A project with no eval can get one from `/claude-api build-eval`.

5. **If an eval can't be built now, do the cheap check.** Pull a sample of real inputs and lay the old outputs beside the new ones. This is weaker evidence than an eval and doesn't change the status of the result.

6. **Label honestly.** With no eval, faster timings are directions and the word "win" is unavailable, since any change may have altered answers. Write "quality not checked" on the diff and in the report, and repeat it in the commit message if the change ships:

```
Shorten summary output to reduce wait (quality not checked)
```

7. **Report the null result when that is the finding.** "Can't tell" is the correct outcome for a difference inside the noise.